The Sonnet orchestrator in the Claude Cookbook's decomposed claims agent (cost optimization guide, August 9, 2026) is the single Claude API call that decides a claim after Haiku subagents have gathered the facts. Its context is kept short. It never sees the underwriting manual; its system prompt is a rule card, a condensed list of the manual's decision rules, and its user message holds the claim summary plus the subagents' findings. The only tools it has are the terminal actions that settle a claim, and the rule card ends with "Take exactly one action via the tools provided."